An engineer asked to evaluate review tools wants to hear from people who use one every day. Anthropic's case study on Graphite quotes three customers of Graphite Reviewer, the AI code reviewer powered by Claude. Nik Koblov, Head of Engineering at Ramp, said its “automatic comments catch subtle errors before they become bugs.” Ben Kraft of Notion called it “impressively high-signal” and said it had already caught several real bugs before they reached customers. Brian Michel of The Browser Company said it “strikes a good balance between showing problems and not being annoying,” and that he can iterate faster. Together these accounts address her two worries, missed errors and excessive noise, though each is the customer's own view.